**"Claude Platform on AWS" is just the new name for Amazon Bedrock, right?**

They are two different platforms. Claude Platform on AWS is operated by Anthropic and offers same-day parity with the first-party Claude API. Amazon Bedrock is tracked separately and has its own list of supported features, so a statement about one tells you nothing certain about the other.

Two examples make the gap concrete. The server-side web search tool works on Claude Platform on AWS and is not supported on Bedrock. The data residency parameter `inference_geo` follows the same pattern: supported on Claude Platform on AWS, unsupported on Bedrock. Work out which of the two your code targets before picking features.